**Reading marketplace removal and refresh results from a script in Claude Code**

A script that removes or refreshes a Claude Code plugin marketplace can read the outcome from the final line of stdout, where a single JSON object reports success or failure together with the command's message. This needs Claude Code v2.1.287 or later. Refreshing every marketplace at once can't produce it: that nameless form rejects the option with exit code `1`, so name the marketplace you are updating. The option is `--json`, accepted by both `claude plugin marketplace update` and `claude plugin marketplace remove`.

```bash
claude plugin marketplace update your-marketplace --json
```